A knowledge manager at a mid-sized firm removed one outside tool connection this morning and added another. She wants the record of what is connected brought up to date, but she does not want her role or practice details changed.

The legal-builder-hub plugin in Anthropic's anthropics/claude-for-legal repository offers an argument for this, intended for use after adding or removing an MCP connector:

```
/legal-builder-hub:cold-start-interview --check-integrations
```

With `--check-integrations`, Claude re-runs only the integration-availability check from Part 0, the opening role and integration stage of the interview. It then updates the `## Available integrations` table in `~/.claude/plugins/config/claude-for-legal/legal-builder-hub/CLAUDE.md`. The role and the practice profile stay untouched, so she gets a refreshed table without going through the five profile questions again.